`compact-2026-09-04` is the beta header for on-demand compaction on the Claude API, needed on the compaction request and on every later request that carries the `compaction` block. Omit it on the compaction request and the 400 says the `compaction` parameter `requires anthropic-beta: compact-2026-09-04`. Omit it on a later request and the 400 is a validation error saying `compaction` is not one of the expected content block types, with no mention of the header. In Python, pass it to each `client.beta.messages.create` call:

```python
betas=["compact-2026-09-04"],
```